# Tool Access in Claude: What It Is and Why It Exists

A connector is a service that a user has connected to Claude, and each one occupies some space in a conversation. With only a few connected services, that cost is rarely noticeable. As the connector library grows, however, the overhead adds up, and the combined total can shrink the room left for the material the user actually came to work on: documents, code, and the history of the conversation itself.

**Tool access** is the Claude setting that addresses this. It governs when connectors are loaded into a conversation and how that loading happens. Managing it helps Claude work more accurately and efficiently, and the benefit matters most to people who have added 10 or more connectors.

The setting offers three modes:

1. **Auto**, the default
2. **Always available**
3. **On demand**

Auto leaves the choice to Claude. Claude looks at what the user is working on and decides dynamically which connectors to load. For most users this is the best place to start, and because it is the default, someone who has never opened the setting is already using it. The other two modes fix the behavior in advance: Always available loads every connector when a conversation begins, and On demand waits until Claude has searched for the connectors that fit the request.

All users can choose among these modes. They are available on Claude, Cowork, Claude Desktop, and Claude Mobile, the last on both iOS and Android.